Claude Tag handles document review from Slack: it reads documents stored in a connected tool, checks them against a checklist or policy, and posts what it finds in the thread where you asked. Five review patterns are supported. You can check a single document, run a batch review over many documents, work through a filing list item by item, compare a new draft with a past review, or set up a scheduled weekly sweep. The channel needs a Knowledge and docs connection, such as Google Drive, Notion, or Confluence, for any of them.